Five of the latest Claude models are covered by only four migration guides on Claude Platform, because two models share one. Someone upgrading to Claude Sonnet 5.6 opens a guide named for that model alone, and the same is true of Claude Opus 5.6 and Claude Haiku 5.5. A developer moving to Claude Mythos 5.2 reads the same guide as one moving to Claude Fable 5.2: Anthropic's combined Claude Fable 5.2 and Claude Mythos 5.2 migration guide.